**The three levels of the Bedrock Edition compared**

The table of contents of Anthropic's Prompt Engineering Interactive Tutorial - Bedrock Edition (anthropics/courses repository on GitHub) sorts its chapters under three headings: Beginner, Intermediate and Advanced.

| Level | Chapters | Titles |
|---|---|---|
| Beginner | 1 to 3 | Basic Prompt Structure; Being Clear and Direct; Assigning Roles |
| Intermediate | 4 to 7 | Separating Data from Instructions; Formatting Output & Speaking for Claude; Precognition (Thinking Step by Step); Using Examples |
| Advanced | 8 and 9 | Avoiding Hallucinations; Building Complex Prompts (Industry Use Cases) |

By chapter count, Intermediate is the largest level. It runs from Chapter 4, Separating Data from Instructions, to Chapter 7, Using Examples, which makes four chapters. Beginner has three, opening with Basic Prompt Structure and closing with Assigning Roles. Advanced has the fewest numbered chapters, with two: Chapter 8 is Avoiding Hallucinations, and Chapter 9 is Building Complex Prompts (Industry Use Cases).

One more part appears in the table of contents after Chapter 9. It is the appendix, titled "Beyond Standard Prompting", and it carries no chapter number. Its four topics are chaining prompts, tool use, empirical performance evaluations, and search & retrieval.